**Our shared helper builds tool results from just an ID and content. Surely the ID already tells the API which toolset a result belongs to, so can we reuse the helper for computer use?**

It needs one more field first. Under `computer_toolset_20260801`, every `tool_result` that answers a member tool (an individual action such as `left_click` or `screenshot`) must carry `"toolset_name": "computer"`. The Messages API rejects a result that leaves `toolset_name` out. It also rejects one that names a different toolset from the `tool_use` block it answers. Have the helper copy the value from the originating block:

```json
{
  "type": "tool_result",
  "tool_use_id": "toolu_01Ppr3sZ3TnE9m6VUu4RyH2K",
  "toolset_name": "computer",
  "content": [{ "type": "text", "text": "OK" }]
}
```

The rule covers every member result, including those marked `is_error: true`.